# Self-check quiz: client-side fallback in the Claude SDKs

Client-side fallback is a beta feature for the Messages API that retries refused requests from inside the SDK.

**1. A client makes Messages calls from forty places in a codebase. How many times is fallback configured?**
Once. The feature is middleware, code that runs around each request, and it is set on the client. That one setting covers every request the client sends, and the application needs no retry code.

**2. The first fallback model also refuses, and a second is listed. What does the second receive?**
It receives the original request. The middleware works through the list until a model answers or the list is used up.

**3. Is a cached conversation billed for another cache write on retry?**
No. The middleware redeems fallback credit for the developer, which prevents that second charge.

**4. Which Sonnet and Haiku models support the feature, and which others?**
`claude-sonnet-5-6`, `claude-sonnet-5-5` and `claude-haiku-5-5` do. The rest are `claude-opus-5-6`, `claude-opus-5-5`, `claude-opus-5`, `claude-fable-5-2`, `claude-fable-5-1`, `claude-fable-5`, `claude-mythos-5-2`, `claude-mythos-5-1` and `claude-mythos-5`.

**5. A developer uses the Ruby SDK, and the API can't retry for the model and platform in use. Does client-side fallback fit?**
Yes. An SDK user with no API-side retry is a main case for it. Another is a developer who wants to pick the fallback models and keep each conversation on whichever one answered.

**6. When should something else be used?**
Server-side fallback is the choice where it is available, since it needs one request rather than two. A hand-written retry with fallback credit suits HTTP callers and custom logic.